Choosing a classic Zoom OAuth scope for user roles depends on what the app does and whose roles it touches. Viewing all user roles corresponds to `role:read:admin`. Viewing and managing all user roles corresponds to `role:write:admin`, and viewing and managing the user roles of sub accounts corresponds to `role:master`. Together these three make up the Role category, as documented by the Zoom plugin for Claude in anthropics/knowledge-work-plugins.